A product manager at a regional hotel-booking site is drafting a pitch to let customers type what they want in ordinary sentences instead of clicking through filters. Her executives will ask whether large companies already do this.

Anthropic says they do. In announcing its blueprint for commerce agents, Anthropic stated that many of the world's largest retailers, marketplaces, e-commerce platforms and travel companies use Claude to build agents that make shopping easier. It named Shopify and Priceline as examples of enterprise customers with such agents.

Anthropic describes what those agents let consumers do in four steps: use AI to search for what they want in plain language, find it, compare it, and buy it. She cites the two company names in her pitch and uses that sequence, from search through purchase, as the outline of the experience she is proposing.